A nightly Bash job backs up an observatory's weather readings, and its maintainer wants to ask Claude questions from the same script without adding a Python file.

The `ant` CLI command `ant messages create` calls the Claude Messages API from a shell. For a short request, it takes `--model`, `--max-tokens` and one `--message` flag per message:

```bash
ant messages create \
  --model claude-opus-5-6 \
  --max-tokens 1024 \
  --message '{role: user, content: "What does dew point mean?"}'
```

The other form supplies a YAML body with `model`, `max_tokens` and `messages` through a heredoc, which lays a multi-turn conversation out line by line:

```bash
ant messages create <<'YAML'
model: claude-opus-5-6
max_tokens: 1024
messages:
  - role: user
    content: Hello, Claude
  - role: assistant
    content: Hello!
  - role: user
    content: What does dew point mean?
YAML
```

Both examples call Claude Opus 5.6. The flag is spelled `--max-tokens` with a hyphen, while the YAML key is `max_tokens` with an underscore.